A recipe app is acquired, and its Claude organization is placed under the buyer's parent organization. The next morning, the job that fetches cases sent by Anthropic for review fails with 403. The developer also wonders whether the repaired job could cover the buyer's other apps.

Both points follow from how keys work with the Safety Cases API (beta, part of the Compliance API) on Claude Platform. Console Admin API keys created before an organization joins a parent organization lose access and return 403. An organization admin has to create another Console Admin API key, and the job must switch to it.

The new key won't cover the other organizations. A Console Admin API key reaches only its own organization's Safety Cases, even under a parent organization, so it sees the recipe app's cases alone.